Don't start troubleshooting a Claude Enterprise MCP tunnel's forward proxy setup merely because a line of the tunnel client's `doctor` output looks skipped. The connection to Anthropic is exercised by the `auth` check, so the lines describing the route carry a different leading word. Read them for the forward proxy's name, which has to be there. These are the `path` lines, and `SKIP` is their expected prefix.